**I'm new to the Claude Console and trying to get my bearings. My impression is that clicking one of the groups in the sidebar brings up a smaller menu just for that group. Is that how it works, and does every group get a summary page too?**

The first part is right. In the Claude Console's new navigation, pages are grouped into sidebar sections, such as Messages and Agents, and each section opens its own short menu. That arrangement replaced a single long scrolling list of pages. Overview pages are a different matter: Anthropic added a new overview page to some sections, not to all of them. Expect a short menu in every section and an overview page only in some.